After a busy month of merges, a maintainer of a nonprofit's donation platform finds that pages have become slower. Dozens of changes went in, and she can't tell which one is responsible. Earlier quick patches only hid the problem for a while.

Anthropic claims in its October 6, 2025 article "Optimize code performance quickly" that Claude Code, its agentic terminal coding tool, handles this kind of question. According to the article, Claude Code autonomously analyzes the entire codebase, correlates recent changes with performance degradation, and provides specific optimization recommendations aimed at root causes rather than symptoms. To try it, she would install it with `npm install -g @anthropic-ai/claude-code`, run `claude` in the project, and ask about ways to optimize the code.